**A crawl result joins a message about another call**

An agent started a site crawl (`toolu_01`) several turns ago as an async call on the Claude Messages API. The latest `user` message answers only a lookup (`toolu_02`), and Claude's reply to it was empty, so the application dropped that reply. Now the crawl completes, and its result goes in beside the lookup's:

```json
{
  "role": "user",
  "content": [
    { "type": "tool_result", "tool_use_id": "toolu_02", "content": "Domain owner: web team" },
    { "type": "tool_result", "tool_use_id": "toolu_01", "content": "Crawl 5: 340 pages, 3 broken links" }
  ]
}
```

Running output would be added in the same way. This is the async tools case where the message has nothing for the call.